**`org_idp_connection_created` (Claude Compliance API activity)**

`org_idp_connection_created` is an activity type returned by GET `/v1/compliance/activities` in the Claude Compliance API. It records that an identity provider (IdP) connection was added to the parent organization. Two fields describe the new connection: `idp_connection_id` identifies it, with a value such as "idpc_01Ab...", and `display_name` is the name that the administrator gave it. An excerpt of such an activity:

```json
{
  "type": "org_idp_connection_created",
  "idp_connection_id": "idpc_01Ab...",
  "display_name": "Main sign-in"
}
```